After asking claude-opus-5-6 to compare regional sales with a `query_database` tool callable from code execution, a developer gets back a tool request in place of an answer. The response holds a `container` ID and a `tool_use` block whose `caller` field points to the code execution run behind the call. Claude's script is waiting and will finish once the developer sends the tool result. The Claude API marks this state in programmatic tool calling with `stop_reason: "tool_use"`.